`ListResourcesResult` is the object an MCP server returns for `resources/list`. This Model Context Protocol 2026-07-28 example lists one resource, the Rust file `main.rs`, with a URI, title, description, MIME type and a 48x48 PNG icon. It also includes a pagination cursor, a cache lifetime hint of 600000 milliseconds and a private cache scope.

```json
{
  "resultType": "complete",
  "resources": [
    {
      "uri": "file:///project/src/main.rs",
      "name": "main.rs",
      "title": "Rust Software Application Main File",
      "description": "Primary application entry point",
      "mimeType": "text/x-rust",
      "icons": [
        {
          "src": "https://example.com/rust-file-icon.png",
          "mimeType": "image/png",
          "sizes": ["48x48"]
        }
      ]
    }
  ],
  "nextCursor": "eyJwYWdlIjogM30=",
  "ttlMs": 600000,
  "cacheScope": "private"
}
```